Other people can commit files to a shared project, and those files could reference paths beyond your working directory. To guard against this, Claude Code lists the affected files in an approval dialog the first time you open an interactive terminal session in such a project. Say no, and they remain disabled with no repeat of the prompt. The references that trigger it are called external imports: imports in a project-level memory file, like CLAUDE.md, that resolve outside the working directory.